**A few specialists and a plan that can change**

Suppose a job calls for a small number of specialists, perhaps one to research and one to review, and the next step depends on what they find. The lead agent needs room to revise its plan as each result arrives. In Claude Code and the Claude Agent SDK, that situation points to subagents, ahead of either a single agent or a dynamic workflow, whose plan is enforced by a script.